Don't assume that the actor on every Claude Academy enrollment (a member's record in a course) will always be a user, because Anthropic can introduce other actor types. Python code reading the Admin API should test the type first and only then read the actor's remaining fields:

```python
enrollments = client.organization.academy.enrollments.list(
    order_by="updated_at", order="asc", limit=1000
)

for enrollment in enrollments:
    if enrollment.actor.type == "user_actor":
        print(enrollment.actor.user_id, enrollment.course_id)
        print(enrollment.status.type, enrollment.updated_at.isoformat())
```

The type to look for is `user_actor`. Access is restricted to Claude Enterprise organizations, and not those with HIPAA readiness enabled.